**Channel instructions in Claude Tag**

Channel instructions are short, plain-language standing guidance for Claude Tag, which is Claude working in a team's Slack channels. Claude Tag reads them in every session in that channel, and they outrank channel memory. They are set on the channel's Configure page. A pilot channel's instructions might read: "Keep answers short and cite the dashboard you used. Only take on reporting questions for this team. Route anything about customer contracts to a human. Never touch production configs."